**Q: If `metadata` is missing from a Managed Agents `session.updated` event, that means it didn't change, correct?**

Not necessarily. In the beta Managed Agents API, `metadata` is absent from `session.updated` in two different situations: when the metadata was unchanged, and when the update cleared it to empty. The field's absence alone can't tell you which one happened. It is present only when the update set non-empty metadata, and in that case it is a map of strings holding the session's full metadata bag after the update, not just the keys that were touched. So overwrite your local copy when `metadata` is present. Clearing behaves differently from `budget` on the same event, which comes through as null when an update removes it.